Subagent routing splits an agent's work across models; in the Claude Cookbook's cost eval on the Claude API (August 9, 2026), Haiku subagents did part of the work and Sonnet made the decision. It was the cheapest interactive configuration tested, at about $0.019 per task. Both trials scored 9/10, however, one claim short of the 10/10 quality bar, because compressing the claims manual into a ruleset made edge-case judgments difficult. Each trial used 120 requests for the 10 claims.